`AnthropicBedrock()`, the Amazon Bedrock client in the Anthropic Python SDK, requires an AWS region in v1, as does `AsyncAnthropicBedrock`. It looks first at the `aws_region=` argument, then at the `AWS_REGION` / `AWS_DEFAULT_REGION` environment variables, then at the boto3 session configuration for the given `aws_profile`. If none supplies a region, construction raises a `ValueError`; pass `aws_region=` or set `AWS_REGION` to fix it.

```python
client = AnthropicBedrock(aws_region="us-east-1")
```